SEP-1850, the Model Context Protocol (MCP) process proposal created on 2025-11-20, is backward compatible with earlier SEPs (MCP proposals) that were written as GitHub Issues. Those remain valid without migration, and historical issue links continue to work. Future SEPs should reference the file locations in `seps/`. Maintainers may backfill older SEPs into that directory for archival purposes, but this is optional. SEP-1850 has Final status and is preserved as a historical record.